**Q: Checklist please. What does a Claude retry need in order to qualify for fallback credit?**

Four conditions apply when you retry a refused Messages API request and want the credit:

1. **Same request.** The prompt, tools and thinking blocks must be repeated exactly.
2. **Permitted target.** The retry goes to a permitted fallback model, not to any model you like.
3. **Timing.** Send it within 5 minutes of the refusal.
4. **Beta on both calls.** Fallback credit is in beta, so the original request and the retry each carry `fallback-credit-2026-07-01`.

The retry also has to include the token itself. Read it from `stop_details.fallback_credit_token` on the refused response and pass it as `fallback_credit_token`. Adding the beta only after a refusal arrives is too late, since the first request needs it as well.